**Third round of fixes on the same failure group, score still flat. Write a fourth?**

Not yet. When you're hill-climbing a Claude-powered app on an eval and one failure bucket (a group of failures with a common cause) has resisted three rounds of content that looks correct to you, re-read that bucket's rubric before writing round four.

The content may be fine while the grading is off. A rubric that is subtly wrong for one feature, or a canonical answer that has gone stale, produces exactly this pattern: a feature that stays put whatever you add. If the re-read leads you to change the rubric, re-grade everything afterwards so you can see how much the grades shifted.